A mistyped model name, an invalid key, an under-privileged key and a faulty request each reach Python code as a different exception when it calls the Claude API through the Anthropic SDK. An invalid model or endpoint arrives as `anthropic.NotFoundError`. When the API key itself is not valid, expect `anthropic.AuthenticationError`; when the key is missing the permissions the call requires, expect `anthropic.PermissionDeniedError`. A bad request comes through as `anthropic.BadRequestError`, whose `e.message` the handler should print or log.